**Checklist before automating Bundle writes with the Claude Tag API**

Work through these checks before scheduling a script that edits Bundles, the objects that hold instructions, repositories, plugins, credentials and domain entries. The Claude Tag API is a beta for Claude Enterprise organizations, and requests send `anthropic-beta: experimental-claude-tag-2026-10-21`. Every refusal named here has status `400` and a code in `error.details.error_code`.

1. **Find out where the organization stands on customer-managed encryption keys (CMEK).** With CMEK, the API won't add repositories or plugins, and it won't add or update credentials or domain entries. The code `cmek_operation_unsupported` means that CMEK is in use. The code `cmek_not_ruled_out` blocks the same changes for an organization that uses CMEK, is approved for it, or has a setup where Anthropic can't exclude it. The Anthropic account team can say what remains changeable.

2. **Set aside the Bundles that are edited in claude.ai.** Both `bundle_on_call` and `bundle_attachment_not_supported` reject a request even when it would leave the Bundle as it is. One operation stays open: the API still deletes credentials from a Bundle with an unsupported attachment.

3. **Read each repository list before writing it.** An entry counts as added when a current read doesn't show it in the same list. Repository errors come from requests that contain such an entry, so the read shows which entries can trigger one.

4. **Plan for `repository_not_available`.** Have the script print `error.details.repositories`. Someone then compares each printed entry with two things: the GitHub organization's connection in claude.ai, and the installation of Claude's GitHub App.